# Decision guide: which Go call fits a task on Bedrock memory versions

Versions of the memories in a Bedrock memory store have their own beta service in the Anthropic Go SDK (anthropic-sdk-go): `client.Beta.Bedrock.MemoryStores.MemoryVersions`. It has exactly three methods, `Get`, `List` and `Redact`. The cases below match a goal to a call.

**You want to see the versions in a store.** Use `MemoryVersions.List(ctx, memoryStoreID, params)` with `anthropic.BetaBedrockMemoryStoreMemoryVersionListParams`. It requests `GET /v1/memory_stores/{memory_store_id}/memory_versions`, and the cursor-paginated result is `(*pagination.PageCursor[anthropic.BetaManagedAgentsBedrockMemoryVersion], error)`.

**You know a version's ID and want that version.** Choose `MemoryVersions.Get(ctx, memoryVersionID, params)`, where `params` is `anthropic.BetaBedrockMemoryStoreMemoryVersionGetParams`. The endpoint is `GET /v1/memory_stores/{memory_store_id}/memory_versions/{memory_version_id}`, and the call yields `(*anthropic.BetaManagedAgentsBedrockMemoryVersion, error)`.

**One version needs to be redacted.** `MemoryVersions.Redact(ctx, memoryVersionID, params)` does this with `anthropic.BetaBedrockMemoryStoreMemoryVersionRedactParams`. It sends `POST /v1/memory_stores/{memory_store_id}/memory_versions/{memory_version_id}/redact` and has the same return type as `Get`.

**The memory itself should be deleted.** That task belongs to the sibling beta service. `client.Beta.Bedrock.MemoryStores.Memories.Delete(ctx, memoryID, params)` takes `anthropic.BetaBedrockMemoryStoreMemoryDeleteParams`, calls `DELETE /v1/memory_stores/{memory_store_id}/memories/{memory_id}`, and returns `(*anthropic.BetaManagedAgentsDeletedMemory, error)`.

**You are looking for a way to create, update or delete a version.** `MemoryVersions` provides no `New`, `Update` or `Delete` method.

Redacting and deleting differ in target, as the two calls show:

```go
// Targets one version
ver, err := client.Beta.Bedrock.MemoryStores.MemoryVersions.Redact(ctx, memoryVersionID, redactParams)

// Targets one memory
gone, err := client.Beta.Bedrock.MemoryStores.Memories.Delete(ctx, memoryID, deleteParams)
```